**Scope and threshold of the Managed Agents output offload**

Large tool output offloading in Claude Managed Agents moves an oversized tool result into a sandbox file, and it works without any configuration. Its threshold of 100,000 counts characters, not tokens; the figure of roughly 25,000 tokens is only an approximate equivalent. Coverage extends to both the built-in agent tools, such as `bash` and `grep` in `agent_toolset_20260401`, and MCP (Model Context Protocol) tools granted through an `mcp_toolset`.